**Is `code_execution_20250825` already obsolete?**

*A teammate told me that any code execution tool type dated 2025 is legacy on the Claude API. Should I be worried about ours?*

Your teammate is right about only one of the two 2025 dates. `code_execution_20250825` is still a current version of the code execution tool, which lets Claude run Bash commands and work with files in a sandboxed container. It shares that status with `code_execution_20260120` and with `code_execution_20260521`, the latest of the three. The legacy version is the older `code_execution_20250522`, which runs Python only.

The newer versions build on yours: `code_execution_20260120` adds REPL state persistence and programmatic tool calling, meaning that sandboxed code can call your own tools. Claude Haiku 4.5 accepts the newer types but gets neither feature, so they behave like `code_execution_20250825` there.